# What revocation ends and what it leaves behind on an MCP tunnel

Revoking is the first tool that an Owner reaches for when a credential for a Claude Enterprise MCP tunnel leaks, but its effect depends on what is revoked.

A *connect token* is the token that a cluster or host uses to connect to the tunnel. In the wrong hands, it could be used to take requests meant for the organization's MCP servers. The Owner finds it under **Connect tokens** on the tunnel's page by its partial **Token** value and selects **Revoke** in its three-dot menu. Legitimate users lose access too: each cluster or host on that token disconnects until it gets a replacement.

A *setup token* carries a different power. Until it is revoked, whoever holds it can add or revoke a certificate authority (CA). The Owner revokes it the same way, under **Setup tokens**, but a CA that the holder added remains active afterward. To check the tunnel, the engineer who runs the tunnel stack lists the CAs that belong there, and the Owner holds that list against **Certificates** on the tunnel's page.

Revoking a *CA* takes effect at once. Requests fail immediately on any install that still uses it, and they keep failing until an Owner adds the CA again or the engineer replaces it. A CA whose key could be exposed must never be added again, which leaves replacement.

The procedure for a single kind of exposed token runs in three stages: revoke the token, check the certificates and tokens, then deploy new connect tokens. The third stage applies only to a connect token leak, so a setup token response doesn't include it.